The `can_use_tool` handler in the Python Agent SDK is a permission callback, and it does not see every request to leave the sandbox. When the model sets `dangerouslyDisableSandbox: True` in a tool input, Claude Code evaluates permissions, and some of those requests skip the handler. One example is a command approved by an allow rule like `Bash(curl *)`: Claude Code doesn't call the handler for it, so authorization logic written there is never applied to that command.